**Before we close our Claude Enterprise organization, how do we keep the audit logs?**

Export them first, because audit logs don't move to Claude Desktop on 3P (Claude Desktop on a third-party provider) through the import. An Owner or Primary Owner of the Claude Enterprise organization can export the past 180 days of audit logs, and this should be done before you close the organization.

One exception changes the method. If your organization uses customer-managed encryption keys, use the Compliance API instead of that export.